**Q: Quick check: in Anthropic's commerce-agents reference, the model doesn't apply merchant changes itself?**

Correct. In the `anthropics/commerce-agents` reference, a merchant agent's writes are staged, subject to guardrails, and applied on the host's mark rather than by the model. The code is in `merchant_agent/changes.py` and `merchant_agent/gates.py`, and the commerce-merchant-operations skill in the commerce-builder Claude Code plugin covers it. When `/review-commerce-agent` maps an existing merchant agent, its Writes row records who applies a change and how the code knows. An agent with "Merchant writes applied by the model" is compared with this staged pattern in the conversion table.